trade-study-report, a Claude for Manufacturing skill, instructs Claude to locate the plant setup before doing anything else. Working from the task's own folder, and never using `cd` to enter the plugin, Claude is told to run:

```
python3 -I <this skill's folder>/../../shared/scripts/plant_setup.py find
```

It then does the `setup_page_first` step, reads the profile at `profile_path`, and reads any rate at `rates_path`.